**`HookSpecificOutput` (Claude Agent SDK, Python)**

`HookSpecificOutput` is the type of the optional `hookSpecificOutput` key that a hook callback can include in a `SyncHookJSONOutput` return value. It is a discriminated union: each member is a `TypedDict` for one hook event, and the `hookEventName` field decides which other fields are valid. Members include `PreToolUseHookSpecificOutput`, `PostToolUseHookSpecificOutput`, `UserPromptSubmitHookSpecificOutput`, `PermissionRequestHookSpecificOutput` and `StopHookSpecificOutput`, among others.

```python
hookSpecificOutput: NotRequired[HookSpecificOutput]
```